The snowmaking planner at a ski resort sleeps every time Claude asks to pause. Some of those sleeps happen with nothing running, and others delay a quick temperature reading.

The planner uses async tools on the Claude Messages API: slow calls get a first `tool_result` with `status: "running"`, and `claude-opus-5-6` calls the `wait` tool when it has nothing else to do or say. Holding a `wait` call means leaving it unanswered for a while, and two checks decide whether to do it:

1. Is at least one tool call still running? If not, no result can arrive, so don't hold.
2. Does the response call only `wait`? If it also calls another tool, don't hold. One message answers every call of a response, so a hold would delay that tool's first result.

Hold only when both answers are yes. Otherwise, skip the hold and answer the `wait` call with an ordinary `tool_result`.